**Agent teams: `TeamCreate` and `TeamDelete` removed in Claude Code 2.1.178**

`TeamCreate` and `TeamDelete` were tools of the agent teams feature in Claude Code, and version 2.1.178 removed them. Every session now has one implicit team, provided this environment variable is set:

```bash
CLAUDE_CODE_EXPERIMENTAL_AGENT_TEAMS=1
```

Teammates are spawned directly with the Agent tool's `name` parameter, and no setup step is needed. The `team_name` parameter on the Agent tool is still accepted, but it is ignored.